A freelance developer named Tomasz is writing a small Node service that sends podcast clips off for transcription, and he wants working code for the signed token each request needs.

The Scribe skill in the partner-built Zoom plugin includes a Node example that builds the JWT (JSON Web Token) for Zoom's Scribe API with the `jsrsasign` library:

```js
import { KJUR } from 'jsrsasign';

export function generateJWT(apiKey, apiSecret) {
  const iat = Math.round(Date.now() / 1000) - 30;
  const exp = iat + 60 * 60;
  return KJUR.jws.JWS.sign(
    'HS256',
    JSON.stringify({ alg: 'HS256', typ: 'JWT' }),
    JSON.stringify({ iss: apiKey, iat, exp }),
    apiSecret,
  );
}
```

The header is `{ alg: 'HS256', typ: 'JWT' }` and the payload is `{ iss: apiKey, iat, exp }`, so the key becomes the issuer and the secret does the signing. The `iat` value is the current Unix time in seconds minus 30. The `exp` value is `iat + 60 * 60`, one hour after `iat`, which matches the skill's advice to keep expiration to one hour or less.